**So the description field in TRES plugin feedback is basically my answers pasted under Claude's questions?**

That is what the skill tells Claude to avoid. In the TRES Finance plugin for Claude Code, the `tres-request-skill-update` skill says to synthesize the user's answers into a clear, readable narrative and adds, "don't just dump Q&A pairs." Claude is told to lead with the most important point and to include concrete details such as transaction hashes, error messages and specific steps, on the reasoning that these details are what make feedback actionable. When the feedback is positive, the description should be specific about what worked and why it mattered.